**Handling members' connector requests as a Claude organization owner**

*Q: Where do connector requests from my team show up? I tried approving one and got "That connector is already installed."*

In Organization settings, requests are on the Requests tab of Notifications. If a bell appears at the top of the page, select it and then Requests. Organizations that have a Home page see them on its Requests tab instead.

An Owner or Primary Owner has three choices for each request: approve it, which adds the connector for the organization; decline it; or decline and block the connector, so nobody else can request it until an owner adds it.

Your error means the organization already has that connector. Approving such a request fails, so decline it. Members usually can't send these requests and are told to connect it themselves.